**Q: I dedupe events and skip calls that already have results, so history replay should be safe. Anything left to worry about with subagents? Python, Claude Managed Agents, async tools enabled.**

One gap remains. The async tools setting covers subagents too, and their waiting calls reach the session stream. Suppose the connection drops, a subagent issues a tool call, and its thread terminates before you are back. On replay, that tool-use event is new to your client, and if no result has closed it, both of your filters let it through. The client then starts work for a thread that has already ended. Anthropic's example Python client has this limitation. To close the gap, also track `session.thread_status_terminated` events, and drop any call that belongs to a terminated thread instead of confirming or running it.